**Compacting a Claude conversation without pausing or losing recent turns**

Three needs come up when an application asks Claude to summarize history through on-demand compaction in the Messages API. To let the conversation carry on with its complete history until the summary is ready to swap in, use background compaction. To retain the most recent few turns verbatim behind a summary of the older ones, use keep-tail compaction. To have the SDK's tool-use loop helper issue the request after the present turn and its tool calls are done, use the tool runner compaction helper.